# Decision Guide: Is a Claude Code Failure About Authentication or the Network?

Claude Code's error reference sorts runtime messages into categories, and the category tells you which guidance applies. Work through these questions in order. They are valid for the CLI, the Desktop app and cloud sessions.

**Does the message name a cloud provider's credentials or sign-in?** It is an authentication error. This covers:

- AWS: `AWS credentials expired or invalid`, `AWS authentication failed`, `Could not load AWS credentials`
- Google Cloud: `Google Cloud credentials expired or invalid`, `Google Cloud authentication failed`, `Could not load Google Cloud credentials`, and `Could not load the default credentials` on Google Cloud's Agent Platform
- Microsoft: `Microsoft Foundry authentication failed`

**Is it one of the AWS timeouts?** These are authentication errors too, even though a timeout looks like a connectivity fault:

- `AWS default-chain credential resolve timed out`
- `Timed out after 60s waiting for AWS`
- `A request to AWS timed out. Check your network and proxy settings, then try again.`

The third one tells you to check network and proxy settings, yet it remains in the authentication category.

**Does it say Claude Code cannot connect?** It is a network error. `Unable to connect to API` belongs here, as does `Unable to connect to API (INVALID_PURPOSE)` or `INVALID_PURPOSE` appearing during setup or `/login`. Seeing that code in the middle of a login does not make it an authentication problem.

**Does it end with an error code in parentheses after one of these phrases?** `Connection refused —`, `Can't reach the API server —`, `No internet route —`, `Couldn't connect through your proxy` and `Connection dropped` are all network errors.